**Viewing a plugin's shares**

Listing is the single operation that the Anthropic Python SDK provides for the shares of an organization's plugin. The request is GET /v1/organizations/plugins/{plugin_id}/shares, and the response is a `SyncPageCursor` whose items are `BetaPluginShare` objects. To make it, pass the plugin ID and any request parameters to the beta method `client.beta.organization.plugins.shares.list(plugin_id, **params)`.

```python
# client: an SDK client; params: request parameters
plugins = client.beta.organization.plugins
plugin_shares = plugins.shares.list(plugin_id, **params)  # SyncPageCursor[BetaPluginShare]
```